The list of C2PA-signable formats for output of the code execution tool on the Claude API spans three media types. Images include PNG, JPEG, GIF, WebP, TIFF, HEIC, AVIF, and SVG. Video includes MP4 and MOV. Audio includes MP3, WAV, FLAC, and M4A. Files in these formats carry a Content Credential (a signed metadata manifest) when downloaded through the Files API. Text files, PDFs, and office documents are unsupported for signing and arrive without one.